A date parser in a ski resort's booking assistant backend crashes on some of Anthropic's messages because the due date is empty. The developer needs to know whether that is bad data.

It is valid. In the Safety Cases API (beta, part of the Compliance API), such a message is a Safety Notice, and `respond_by` is `null` when it has no deadline. The object's fields are `type`, `id`, `organization_id`, `case_ids`, `kind`, `created_at`, `message`, and `respond_by`. An excerpt of one that has a deadline:

```json
{
  "type": "compliance_review_notice",
  "id": "rvn_01Jt5Yw2MnQx8VbK4zRcHd6F",
  "case_ids": ["rvc_01Hq3Zt8KpWv5NcR2yLbXs7D"],
  "kind": { "type": "response_requested" },
  "respond_by": "2026-11-30T18:42:07Z"
}
```

The file form of this record, a Safety Notice file, carries the same fields except that it drops `type` and `organization_id` and adds `schema_version`.